**Q: If I feed a model a screenshot of my agent's output, what should it be looking for?**

Four checks appear in Anthropic's September 2025 article "Building agents with the Claude Agent SDK," under its discussion of visual feedback:

- **Layout:** whether elements are positioned correctly and spacing is appropriate.
- **Styling:** whether colors, fonts and formatting appear as intended.
- **Content hierarchy:** whether information is presented in the right order with proper emphasis.
- **Responsiveness:** whether the result looks broken or cramped.

The last check carries a caution. Anthropic notes that a single screenshot has limited viewport information, which restricts how much one image can show about responsiveness.